`contact_center:read:variable_log:admin` is the granular OAuth scope for the Get a variable log endpoint in Zoom Contact Center. The Zoom plugin's `granular-scopes.md`, in Anthropic's knowledge-work-plugins repository, shows two more scopes for variable logs in its Variables table: `contact_center:read:list_variable_logs:admin` for List variable logs and `contact_center:delete:variable_log:admin` for Delete a variable log.